Tracking deadlines in a jurisdiction with no built-in maintenance rules requires the user to supply them. Claude asks which events recur, such as renewals every N years, annual annuities or declarations of use, and which date starts the clock: filing, registration, grant, national phase entry or some other anniversary. It also asks about any grace period and its cost, and whether a foreign associate or local agent is in charge. Later assets in the same jurisdiction reuse what is saved under `custom_rules:`. Anthropic's ip-legal portfolio skill (claude-for-legal repository) calls this custom rules capture.